`claude_meetings` is a `product` value defined for the legacy Claude Enterprise endpoint `GET /v1/organizations/analytics/user_usage_report` (scope `read:analytics`). It denotes work that Claude Meetings runs for the organization rather than for a user account. Some of that work is reported under `claude_code` instead, including work from before the organization's reports began to show `claude_meetings`. Other Claude Meetings usage, such as Claude using a member's connectors in a meeting, is reported as that member's own usage and not under `claude_meetings`.